**Q: I've run self-hosted sandboxes before and always ask this: in the claude-quickstarts NVIDIA OpenShell demo, can the agent get at the session token, and what could it do with it?**

The demo's README says to treat the session token as readable by the agent. The token is the per-session credential given to the worker, `ant beta:worker run`, and it sits in the worker's memory. The agent runs arbitrary bash in the sandbox, and its shell runs as the same user as the worker.

Holding the token, the agent can send its own Claude Managed Agents session any event the token allows, not only tool results. It can also stop its own work item, the queue entry a session gets each time it has something to run.